Some token issuers share one URL across many customers and tell them apart with a claim. Claude Managed Agents differs, giving every customer its own issuer URL. Still, when your authorization server verifies a workload authorization grant (the beta JWT that identifies an agent), it is worth considering a second check on top of the required exact match between `iss` and a stored customer URL. The claim for that extra check is `tenant`.